**Uninstalling the Claude Tag app**

Uninstalling Claude Tag removes Claude from a Slack workspace. Anthropic then deletes the same Claude data that disconnecting the workspace would (sessions and transcripts, memory, routines and artifacts, scopes, and members' account links), plus the app's installation credential. On Slack Enterprise Grid, this holds when the app was installed on an individual workspace and is uninstalled there. If the Grid is connected to Claude and an org-wide installation also includes that workspace, Claude keeps working there and the data might not be deleted.